**`anthropic-user-profile-id` and lasting 404s on Claude Platform**

The `anthropic-user-profile-id` header can cause a lasting 404 error on a Safety Cases API message read (a request to read a flagged message) on Claude Platform when it doesn't match the message. A related cause involves the credential: you sent the message with a user profile, and your credential can't read such messages. Consider both when only some reads fail with 404.